Invitations show up in three tool names, `invite_to_workspace`, `get_invite_link` and `cancel_invitations`, and membership in three more, `join_workspace`, `leave_workspace` and `list_members`. Adding `create_workspace`, `get_workspace` and `get_profile` brings the group to nine tools named for workspaces, members, invitations or profiles. All nine appear in the tool list of the Jetpost plugin, whose Claude marketplace listing describes it as a shared inbox for a user, their team and their AI.